**Designs, slide decks, and design systems in the Claude Desktop migration**

Designs and slide decks are not migrated when Claude Desktop moves from a cloud provider to Claude Enterprise, and neither are design systems that users added on their computers. All of these stay on the computer, in the application-data directory of Claude (third-party), the app as it ran on the cloud provider. An administrator who plans to move everyone to Claude Enterprise should first have users export the designs and decks they need.